**"5-hour limit" in Claude Code usage messages**

"5-hour limit" became the name for the 5-hour usage window in Claude Code's usage limit messages with version 2.1.312, released October 27, 2026. It replaced the earlier wording, "session limit". The VS Code extension adopted "5-hour limit" in the same release and changed usage limit resets to show a clock time, as in "Resets at 3:10 PM".